Even when an upgrade to `anthropic` 1.x is limited to a directory like `src/`, some files outside it are affected. The requirement for the Claude API's Python SDK is declared at the project root, and root-level dependency files are included whenever code under them is being upgraded. Those files are the manifests and lockfiles: `pyproject.toml`, `requirements*.txt`, `setup.py`/`setup.cfg`, `Pipfile`, `uv.lock` and `poetry.lock`.